**Q: I'm going through recent Anthropic CLI releases for our Google Cloud team. Which one added Google-managed data controls, and do they apply only to projects?**

That was Anthropic CLI (`ant`) 2.14.0, released on 2026-11-24, and the controls weren't limited to projects. The release added Google-managed data controls in two places: for Google Cloud projects and for user profiles.

A third API feature shipped alongside them, which was support for compliance review cases, notices and items. Those three additions made up the features of 2.14.0, so your team needs that version or a later one to use any of them from the CLI.